# Worked example: upgrading the `ant` CLI from 1.12.0 to 1.20.0

A team runs version 1.12.0 (2026-06-09) of Anthropic's `ant` CLI and has five items on its wish list. It wants the release that introduced each one.

**Item 1: call claude-sonnet-5.** Support for the model was added in 1.13.0 on 2026-06-30. The 20260318 web fetch and support tools were added in that release too.

**Item 2: receive deployment webhook events from Managed Agents.** These arrived in 1.14.0, also dated 2026-06-30. The release added agent webhook events as well, plus event delta streaming, agent overrides, reverse pagination and vault credential injection scoping. Because 1.13.0 and 1.14.0 share a date, the version number is the value to check.

**Item 3: use dreaming.** API support for dreaming came in 1.17.0 on 2026-07-10. The release before it, 1.16.0 (2026-07-02), had added the `agent-memory-2026-07-22` beta header.

**Item 4: work with MCP Tunnels.** Version 1.18.0, released on 2026-07-16, added API support for them.

**Item 5: recognize `model_context_window_exceeded`.** This new stop reason, a value reporting why a response ended, was added in 1.20.0 on 2026-07-23.

**Result.** The introducing releases are 1.13.0, 1.14.0, 1.17.0, 1.18.0 and 1.20.0, so the complete list points to 1.20.0. Without item 5, the highest number would be 1.18.0, set by MCP Tunnels. With only the first two items, it would be 1.14.0.